**When to pick the Claude Agent SDK**

The Claude Agent SDK is a library that runs the Claude Code binary. It brings Claude Code's capabilities along, among them built-in tools, permissions, sessions, and hooks. It is the right choice when the goal is to embed Claude Code's agent inside your own application, written in Python or TypeScript, and to have it run in a process that you operate.